**`"latest"`, batching and specific prompts: token tips for Claude Skills**

The `"latest"` version value is the one to use for Anthropic skills, because it is automatically optimized, according to the October 2025 Claude Cookbook Skills notebook (Python SDK, Skills beta). It is set in the skill entry of the `container` parameter:

```python
container={"skills": [{"type": "anthropic", "skill_id": "pptx", "version": "latest"}]}
```

Two related token tips are to batch operations by creating multiple files in one conversation when possible, and to give clear, specific instructions so that fewer iterations are needed.